**Memo to finance: when Claude usage is billed at 1.1x**

Engineers can ask Claude to run inference only on US-based infrastructure by setting `inference_geo` to `"us"`. This memo lists where that choice shows up in spending.

*The rule.* For Claude 4.6 and later models, US-only inference costs 1.1 times the standard rate. All four token categories are covered: input, output, cache writes and cache reads, each from the model's own standard price. Usage with `"global"` routing is charged at the standard rate.

*Long prompts.* Claude Haiku 5.5 charges more for prompts above 100,000 tokens. With US-only inference, multiply those higher prices by 1.1 as well.

*Agents.* A Claude Managed Agents agent can pin `inference_geo` to `"us"` in its model configuration. Model requests in sessions running that agent are then priced at 1.1x.

*Committed capacity.* Under a Priority Tier commitment, US-only tokens use up the committed TPM (tokens per minute) faster: 1.1 tokens for each token consumed. This mirrors the way other multipliers, such as prompt caching, change burndown.

*Which accounts.* Expect the multiplier on the first-party Claude API, Claude Platform on AWS, and Claude Models on Google Cloud (Anthropic managed). Claude in Microsoft Foundry applies it to Azure-hosted deployments that use the US Data Zone Standard deployment type. Don't apply it to Amazon Bedrock or Claude Models on Google Cloud (Google managed); these are partner-operated and set their own regional pricing.